**JSON shape question: in a Claude API federation rule for Google Cloud, does the audience go inside `claims` or next to it?**

Next to it. In a Workload Identity Federation rule, the `match` block describes the Google identity tokens the rule accepts, and for Google Cloud it holds an `audience` string and a `claims` object as siblings:

```json
"match": {
  "audience": "https://api.anthropic.com",
  "claims": {
    "sub": "104892101234567890123",
    "email": "inference-worker@my-project.iam.gserviceaccount.com"
  }
}
```

Set `audience` to the exact value your workload requests from the metadata server. Inside `claims`, `sub` is the Google service account's numeric unique ID and `email` is its readable address; swap in your own account's values. Match `sub` exactly, and never use `subject_prefix` for Google tokens.